**Using `tool_removal` to stop calls to a custom tool**

A `tool_removal` block withdraws a tool in a Claude Messages API conversation. With async tools, it is how you stop Claude from calling a custom tool: keep the tool's definition and withdraw the tool with the block. `tool_removal` is part of mid-conversation tool changes, which are in beta. On a model without that feature, answer further calls to the tool with a `failed` result that says the tool is no longer available.